Argo CD's automated sync deploys each edit immediately, so it must be turned off before a wrong MCP tunnel domain or ID is edited in a Claude Enterprise install. The correction calls for editing the value and holding the deployment until a later stage. Argo CD users have one more preparation: record the current value of `setup.skip`, then set `setup.skip` to `false`.